**Q: Before I connect Claude to our Rillet ledger, I want to check something. I figured the plugin can add records but has no way to remove them. True?**

That is mistaken. The Rillet plugin's listing in the Claude marketplace includes tools for deleting records, among them `delete_a_bill`, `delete_a_bill_payment`, `delete_a_charge`, `delete_a_contract`, `delete_a_credit_memo`, `delete_a_customer`, `delete_a_product`, `delete_a_reimbursement`, `delete_a_usage_record` and `delete_a_vendor`. Going by those names, deletion reaches bills, bill payments, charges, contracts, credit memos, customers, products, reimbursements, usage records and vendors. All ten follow the same `delete_a_` naming pattern. The plugin gives Claude read and write access to the books in Rillet, and these tools sit alongside its tools for creating records.